**I'd love a live status line at the top of my UI and a reasoning summary in an expandable panel underneath. Can one Claude request give me both?**

No, one request gets titles or summaries, never the two together. Thinking titles are a beta feature of the Claude Messages API: short status lines that say what Claude is working on. When you stream with `thinking.display` set to `"titles"` and send the `thinking-display-titles-2026-12-01` beta, the titles take the place of the summary in each thinking block. That leaves no summary to fill your expandable panel.

Pick per request. Use titles where a status line is enough, and show a summary of the thinking where users should be able to see the reasoning.